**Q: Trace files from my Claude app's eval are huge and full of gibberish characters wherever a tool returned a picture. What's the proper format?**

That gibberish is raw base64 or a binary blob embedded in the trace text, which bloats the file and renders as noise. Write each image or binary payload to a sidecar file instead, and put a markdown reference at the point in the turn where it appeared. For an image:

```
![](<path from flow root>)
```

Anything else gets a link. The hill-climbing report then shows a thumbnail, and the analyzer subagent that reads train traces can still open the real file. Reserve a bare placeholder like `<[binary: 12kB]>` for payloads that genuinely aren't worth keeping.